At the end of each term, a data analyst at a community college compiles figures on past Zoom classes. Nothing has to arrive live, and she would be content to fetch everything in one scheduled run.

The simplest fit is Pattern 5 of "Retrieve Meeting Details and Subscribe to Events", a guide in the partner-built Zoom plugin for Claude (repository anthropics/knowledge-work-plugins). Pattern 5 is polling the Reports API, meaning that her code asks Zoom for data instead of waiting for events to be sent. The guide recommends it for historical data and batch processing, which describes a term-end report. It uses the `zoom-rest-api` skill only, making it the one pattern of the five that needs no second plugin skill. The Reports API is account-level in scope, so she queries it by meeting ID to reach the classes she cares about.